**Which method pulls a header value out?**

*Raw response in hand from `WithRawResponse` (C#, Claude API). I expected to index it like a dictionary and get one string. How is it actually done?*

Call `TryGetHeaderValues` with the header name. It follows the try-pattern: you use the call as an `if` condition, and the result arrives in an `out` parameter. That parameter holds values in the plural, so join them if you want a single string to print.

```csharp
using var response = await client.WithRawResponse.Messages.Create(new MessageCreateParams
{
    Model = "claude-opus-5-6",
    MaxTokens = 1024,
    Messages = [new UserMessageParam { Content = "Hello" }],
});

if (response.TryGetHeaderValues("anthropic-ratelimit-requests-remaining", out var values))
{
    Console.WriteLine(string.Join(", ", values));
}
```

The header in this example is one of the Anthropic rate limit headers.